# How to move an advisor from the Messages API to Claude Managed Agents

An advisor is a higher-intelligence model that a working model consults partway through a task. Both the Messages API and Claude Managed Agents support one in beta, but they configure it in different places. These steps move an existing setup across.

**Step 1: Relocate the configuration.** In the Messages API, the advisor is a tool of type `advisor_20260301` in the request's `tools`. Managed Agents treats it as part of the agent instead of as a tool definition. Put this setting in the agent's `multiagent` block, here naming Claude Opus 5.5:

```json
"advisor": {"type": "enabled", "model": "claude-opus-5-5"}
```

With that in place, the session's primary thread can consult the named model mid-turn.

**Step 2: Leave the tool options behind.** The Messages API tool accepts `max_uses`, `max_tokens` and caching options. The Managed Agents `advisor` setting takes no `max_uses`, `max_tokens` or `caching`, so don't copy them over.

**Step 3: Change how advice is read.** Code that looked for `advisor_tool_result` blocks in a Messages API response needs rewriting. Managed Agents delivers the advice as thread events on the session's event stream.

**Step 4: Confirm model availability.** On the Claude API, both products list the same models for this feature: Claude Fable 5.2, 5.1 and 5; Claude Mythos 5.2, 5.1, 5 and Mythos Preview; Claude Opus 5.6, 5.5, 5, 4.8, 4.7 and 4.6; Claude Sonnet 5.6, 5.5, 5 and 4.6; and Claude Haiku 5.5 and 4.5.